**Did this particular retry get the credit?**

After a refused Claude request is retried with a fallback credit token (beta), the answer is inside the retry's own response and says nothing about any other response. Streaming clients meet it as early as `message_start` and see it repeated in the last `message_delta`. Of the betas that return a token, only `fallback-credit-2026-07-01` provides this outcome. The object to read is `usage.fallback_credit`.